**Claude for summarization**

Claude, from Anthropic, is great at generating concise summaries of long text. The material it can condense includes long articles, news stories, documents, and conversations, and it extends even to books. A person with a lengthy news story or an extended conversation to get through can ask Claude to produce a short version.